Sofia's script prints a GitLab deploy token so that Claude Desktop on 3P can fetch her agency's private plugin catalog, but the clone is refused.

The script is a marketplace credential helper, the executable that supplies a plugin marketplace's credential, and the form that it prints to stdout matters. A bare token is sent as the git password for the username `x-access-token`, which GitHub, GitLab, and Azure DevOps accept; a `url` source gets `Authorization: Bearer <token>`. A GitLab deploy token needs its own username, in the form `gitlab+deploy-token-N`, so Sofia prints two lines:

```text
username=<user>
password=<token>
```

Bitbucket Data Center takes the same form with the username `x-token-auth`, and a `url` source receives these lines as HTTP Basic. To send a bearer header, the helper prints this instead:

```text
authtype=Bearer
credential=<token>
```